Whether a tool call is approved automatically or needs confirmation can be set tool by tool for a Managed Agents agent on Amazon Bedrock. The Anthropic Terraform provider offers the optional nested attributes `always_allow`, `always_ask` and `auto` for this choice. They go inside `permission_policy`, itself optional, which appears on the `grep`, `read` and `web_fetch` configs under `tools.agent_toolset_20260401.configs` in the `anthropic_beta_bedrock_agent` resource.

```terraform
tools = [{
  agent_toolset_20260401 = {
    configs = [{ grep = { permission_policy = { always_allow = {} } } }]
  }
}]
```